Lucía has just joined a marketing team and installed their Claude Code plugin for the campaign tracker. Her token is brand new and copied exactly, yet requests come back with status 403, and she suspects she pasted it wrong.

According to the plugin-dev toolkit's MCP authentication reference in anthropics/claude-plugins-official, which explains how plugins authenticate to Model Context Protocol servers, 403 Forbidden means the token is valid but lacks permissions. Re-pasting it therefore won't help.

The reference points to three things instead. She should check the token's scope and permissions. She should verify the workspace or tenant ID, which plugins for multi-tenant services can take from variables such as `WORKSPACE_ID` or `TENANT_ID`. If both look right, the access may need admin approval, and Lucía would have to ask whoever administers the tracker.